The word "prefix" makes a developer uneasy. His language-tutoring backend on Azure should be the only caller that its Claude access rule admits, and he fears that matching the beginning of an identifier could also let in a longer one.

In Workload Identity Federation, a federation rule can check a Microsoft Entra token's subject with `subject_prefix`, alongside the `claims` map or in place of it. For these Azure identities, `sub` is the managed identity's object ID, a canonical GUID of fixed length. A `subject_prefix` that holds all 36 characters therefore matches that one subject and no other.

This guarantee comes from Entra's subject format. It is not a general property of `subject_prefix`, so he should not assume it for other identity providers. A wildcard or a partial GUID loses the guarantee and matches more identities than intended.